**Q: I've run `dotnet new console` for the MCP weather quickstart in C#. What do I pull in from NuGet? Just the SDK?**

You need two packages, so the SDK alone won't be enough. One is the Model Context Protocol (MCP) SDK, published as `ModelContextProtocol`. The other is .NET Hosting, published as `Microsoft.Extensions.Hosting`. Add both once the project exists:

```bash
dotnet add package ModelContextProtocol
dotnet add package Microsoft.Extensions.Hosting
```

The quickstart's `Program.cs` imports both the `ModelContextProtocol` and `Microsoft.Extensions.Hosting` namespaces, then builds a host and registers the MCP server on it. The project requires the .NET 10 SDK or higher.